**Q: `slack_channel_id` is null on my rows. When does it actually get filled in?**

The legacy Claude Enterprise endpoint `GET /v1/organizations/analytics/user_usage_report` populates `slack_channel_id` only when `slack_channel_id` is in `group_by[]`. The value is the Slack channel the usage originated from. After grouping, it remains null in three cases: usage outside Slack, some Claude Tag (Claude in Slack) usage that has no channel recorded, and usage recorded before channel attribution was enabled. A null therefore does not prove that the usage happened outside Slack.

Keep the report's scope in mind as well. It includes only usage attributed to a user account, so Claude Tag usage in Slack channels with no user account is left out. Requests need an API key with the `read:analytics` scope.